`ArchiveWorkspace` is the IAM action on Claude Platform on AWS that authorizes `POST /v1/organizations/workspaces/{id}/archive`. Workspaces can be archived but cannot be hard deleted. Because the action's name starts with `Archive`, a policy denying `aws-external-anthropic:Delete*` leaves it unblocked. Shutting off all write routes under `/v1/organizations/workspaces` takes a deny on three actions: `CreateWorkspace`, `UpdateWorkspace`, and `ArchiveWorkspace`.